A developer at a podcast-transcript editor sees mixed signals for one customer: the account shows as approved, yet its exemption from data retention has been off for an hour. His cleanup script would normally strip the customer's eligibility flag and start over.

Running it here would do damage. On Claude Platform, zero data retention (ZDR) and Enterprise Frontier Safeguards (EFS) share one mark, and removing the mark ends the customer's EFS approval.

The case is specific: `programs.efs.status` is `active`, but the `data_retention_exemption` feature stays `inactive` for more than a few minutes. An hour is past that threshold, so two actions apply:

- Stop ZDR by moving the customer's requests for models under the platform's ZDR terms to 30-day retention.
- Keep the mark in place.

Removing the mark is the response to a `rejected` status, so the script should tell the two cases apart.